A greenhouse controller gets mixed replies from Claude, and its C# developer has been inspecting each item's raw JSON to work out what kind of thing it is before acting on it.

The Anthropic C# SDK already does that sorting. On the beta Messages endpoint, `BetaMessage.Content` is an `IReadOnlyList<BetaContentBlock>`, and `BetaContentBlock` is a discriminated union: one wrapper type whose value is one of 18 variants. A `TryPick*` method narrows a block to a given variant and fills an `out` variable with the typed object:

```csharp
foreach (BetaContentBlock block in resp.Content)
{
    if (block.TryPickToolUse(out BetaToolUseBlock? tu))
    {
        string vent = tu.Input["vent"].GetString()!;
    }
    else if (block.TryPickCompaction(out BetaCompactionBlock? compaction))
    {
        // Content can hold secrets: test for null only, never show or log it
        Console.WriteLine($"compacted: {compaction.Content is not null}");
    }
}
```

Blocks of any other variant pass through this loop untouched.